**Working in a worktree with configuration from the trusted checkout**

An agent can work in a worktree while taking its project configuration from the trusted checkout the worktree belongs to. With the TypeScript Agent SDK on Claude Code v2.1.275 or later, `CLAUDE.md` files and `.claude/rules/` come from `cwd`. The checkout provides `.mcp.json`, project settings, and the commands, agents, skills, workflows, routines, and output styles under `.claude/`, and `CLAUDE_PROJECT_DIR` points to it. Give the checkout's absolute path to `query()` as `projectConfigRoot`.

```typescript
const options = { cwd: "/repos/app-feature", projectConfigRoot: "/repos/app" };
```